Whether a person wants Claude confined to the material for a single job or pointed at a larger directory used by multiple tasks, both arrangements work with a local folder in Claude Cowork. This option belongs to the Claude desktop app and is selected through Work in a folder in the chat bar. Cowork reads the chosen folder's contents, and the new files it produces are saved next to them.